**Can naming a library and showing a snippet really replace a paragraph of instructions in a Skill?**

*It feels too bare to me.*

Yes, and at roughly a third of the token cost. This Agent Skill section, using Python, takes approximately 50 tokens:

````markdown
## Extract PDF text

Use pdfplumber for text extraction:

```python
import pdfplumber

with pdfplumber.open("file.pdf") as pdf:
    text = pdf.pages[0].extract_text()
```
````

A verbose alternative runs to approximately 150 tokens. It spends them explaining what PDF files are, noting that a library is needed and that many exist, justifying pdfplumber, and mentioning installation with pip. The short version drops all of that because it assumes Claude already knows about PDFs and how libraries work.